**Q: Last week thousands of my Claude batch requests failed validation because of one mistake in my template. How do experienced teams avoid that?**

They test first. Before submitting to the Message Batches API, which processes requests asynchronously, dry run a single request of the same shape through the regular Messages API. That is the recommended way to avoid validation errors in the batch.

Three more practices help with large jobs:

- Check the batch's processing status regularly.
- Build retry logic for the requests that fail.
- Consider dividing a very large dataset into several batches, which are easier to manage.

Give each request a meaningful, unique `custom_id` as well. Results aren't guaranteed to come back in order, and your retry logic needs to know which inputs failed.